A novelist is forty chapters into plotting with a writing app whose assistant looks up characters through a tool. The thread began on Claude Opus 4.8 with thinking turned on. The developer fears a model switch will lose that reasoning, and the app's cleanup step also strips blank blocks to keep stored history tidy.

The fear is unfounded. Claude Fable 5.2 reads the `thinking` blocks from earlier Claude Opus 4.8 turns, so a conversation that moves onto `claude-fable-5-2` keeps that reasoning.

The cleanup step does have to change. In a Claude Fable 5.2 tool-use loop, where the app runs a tool and returns its result, every `thinking` block goes back unchanged along with the tool results, including blocks that are empty. The app should exempt `thinking` blocks from its filter.